**How Claude Approvals evaluates a pull request**

Claude Approvals, the GitHub pull request check in public beta for Team and Enterprise plans, works in three steps. First it reads the policy, the repository file of approval rules, from the default branch. Next it finds the rules that apply and takes the strictest. Then it counts approvals. The result is a check on the pull request and a comment from Claude with the reasons. An approving review appears too, but only if the policy allows it.